**Q: If we join Anthropic's Development Partner Program, do our team's chats in the Claude apps and our production API traffic get shared too?**

They don't. The Development Partner Program, Anthropic's voluntary data-sharing program for eligible organizations, covers one category of data: your Claude Code input and output tokens from the first-party Claude API. When you use Anthropic's commercial products, the data sharing does not apply to the Claude apps, and it does not apply to API calls that are unrelated to Claude Code. A developer's Claude Code session running on the first-party Claude API is therefore provided to Anthropic, while a request that your own application sends to the Claude API, with no connection to Claude Code, stays outside the program.